Authors of existing Model Context Protocol (MCP) servers were not asked to modify them when consent requirements for one-click local installation were introduced. The obligations fall on client implementations, while the wire format and the core protocol stay the same. With only client behavior affected, there is no backward compatibility problem at the protocol level. This is the compatibility position of SEP-1024, the proposal created on 2025-07-22 and preserved as a record of the accepted design.